Pairing an operator instruction with an effort change in the same spot of a Claude API conversation removes a placement exemption. In this pair, both messages must come after a user message (or an assistant message ending in server-tool use), cannot be first, and must end `messages` or precede an assistant turn:

```json
{"role": "system", "content": "Terse mode enabled."},
{"role": "system", "content": [], "output_config": {"effort": ...}}
```

Sent by itself, the second message would be accepted anywhere; appending it after all previously sent content and keeping it in place is still advised. It is the per-message effort message of beta `mid-conversation-output-config-2026-07-01`.